**Q: How can I see which dev channels I passed when Claude Code starts?**

Look just under the startup banner. After you launch Claude Code with `--dangerously-load-development-channels` and accept the dialogs, a dim notice lists the channels you passed. For `server:webhook` it reads:

```text
Channels (experimental) messages from server:webhook inject directly in this session · restart without --dangerously-load-development-channels to stop
```

A channel is an MCP server that pushes outside events into the session, and the feature is in research preview. The notice names each entry you supplied and tells you how to turn them off: restart without the flag. To check whether the server process itself is healthy, run `/mcp` in the session and look at its status.